**Comparison: What Sellers and PMMs Get from the Klue Connector for Claude**

The Klue listing in the Claude marketplace makes separate claims for two audiences of Klue's MCP (Model Context Protocol) connection: sellers and PMMs (product marketing managers).

| | Sellers | PMMs |
|---|---|---|
| What the listing offers | Real-time, cited answers | Analysis, research and content updates |
| Subjects | Positioning, objections and what to do next | Win-loss patterns, competitive signals and voice of buyer |
| Scope named | Their specific deals that are in flight | Content in Klue, which they can update directly via Claude |

Two of the connector's tool families cover the same subjects as these descriptions. Five tools carry the `deals` prefix:

- `deals_find-opportunities`
- `deals_get-buyer-requirements`
- `deals_get-competitors`
- `deals_get-recent-deal-tips`
- `deals_get-deal-tip`

One of the five is a find tool and the other four are get tools. Two of them concern deal tips, with one named for recent tips in the plural and the other for a single tip.

Six further tools cover win-loss material, which comes in two kinds, transcripts and reports. Each kind has a search tool, a list tool and a get tool. The transcript tools are `klue-content_search_win_loss_transcripts`, `klue-content_list_win_loss_transcripts` and `klue-content_get_win_loss_transcript`. The report tools follow the same pattern as `klue-content_search_win_loss_reports`, `klue-content_list_win_loss_reports` and `klue-content_get_win_loss_report`. In both sets the search and list names are plural and the get name is singular.